A public library's IT volunteer maintains a PHP script that has Claude condense problem reports about the self-checkout kiosks. She wants the step traced from start to finish, even on runs where the request throws an exception, and her current code closes its timing only on success.

The OpenTelemetry pattern for placing an Anthropic PHP SDK call under an application span, a timed unit of the app's own work, covers that case. Get a tracer from `OpenTelemetry\API\Globals`, start a span, activate it, make the call in `try`, and clean up in `finally`:

```php
use OpenTelemetry\API\Globals;

$span = Globals::tracerProvider()
    ->getTracer('my-service')
    ->spanBuilder('summarize_issues')
    ->startSpan();
$scope = $span->activate();

try {
    // Anthropic SDK call
} finally {
    $scope->detach();
    $span->end();
}
```

`activate()` returns the scope and makes the span the active one. In `finally`, the scope is detached first and the span is ended second.